**Worked example: one admin sets up ZDR for end customers in the Amazon Bedrock console**

Priya administers both an AWS account and her company's Anthropic organization, and she can accept terms for that organization. Her company is setting up zero data retention (ZDR) for its eligible end customers, the businesses it serves with Claude on Amazon Bedrock. Because she is the admin herself and has a single account, the console suits her. The AWS CLI would be the route if someone else were the admin, if there were many accounts, or if the console hid the program or the **Request access** button.

The company runs traffic in several regions, but Priya requests access only once, since the request is per account. She signs in to the account, opens **Trusted access programs** in the Amazon Bedrock console, and finds the **Zero Data Retention for Platforms** card. She clicks **Request access**, then **Generate token**, copies the application token, and clicks **Continue to Anthropic**. The Anthropic Verification Portal opens and asks for the token, so she pastes it and clicks **Continue**.

A 10-minute window started when the portal opened. Her browser is already signed in, yet she signs in again to the chosen organization. She links the AWS account, answers **Customer use** when asked about its purpose, and accepts the **Platform Zero Data Retention terms**. Had the company accepted them earlier, linking would have been sufficient.

After marking eligible end customers and moving all other traffic out, Priya returns to **Trusted access programs**. Anthropic has approved the account, so the card shows **Opt in**. She clicks it and confirms with a second **Opt in**.